To cut off the access that claude.ai has to a QuickDesign account, a user can delete the connector on the claude.ai side or act from the account settings on the QuickDesign side. Either route is available at any time, according to QuickDesign's skill documentation. What gets revoked are the tokens that were issued through the OAuth flow of QuickDesign's remote MCP server.